`tools.agent_toolset_20260401.configs.web_fetch.url_sources` is a read-only block in the Anthropic Terraform provider's `anthropic_beta_bedrock_agent` data source, which reads a Managed Agents agent on Amazon Bedrock. The block describes which sources contribute URLs that the web_fetch tool may fetch. Three nested attributes make it up: `client_tool_results`, `server_tool_results` and `user_input`. When `url_sources` is not set, it is null, and every source is allowed.